**I'm writing error handling for web fetch and mapped `content_too_large` to "PDF too big." Is that mapping complete?**

It misses a case. Claude's web fetch tool can retrieve something that isn't text, HTML or PDF, a ZIP file for example. If the API estimates that such content won't fit in what remains of the context window, the `web_fetch_tool_result` can carry the `content_too_large` error code too. Your message should cover both causes: a PDF exceeding the request's PDF page or size limits, and another file type too large for the remaining context.

One exception applies to the second cause. The context window check is skipped for fetches made through dynamic filtering, the feature in `web_fetch_20260209` and later where Claude runs code to filter fetched content before it enters the context.